A running-club app assembles race results as bytes in memory and keeps a JSON training log on disk. Both need to reach the Claude API as uploaded files with the right label, and the developer would like one approach for each without writing temp files.

The `toFile` helper in the Anthropic TypeScript SDK covers both. It is a named export of `@anthropic-ai/sdk`, must be awaited, and takes three arguments: the data, a file name, and an options object whose `type` sets the content type.

```typescript
import fs from "node:fs";
import Anthropic, { toFile } from "@anthropic-ai/sdk";

const client = new Anthropic();

await client.files.upload({
  file: await toFile(Buffer.from("my bytes"), "file", { type: "text/plain" })
});

await client.files.upload({
  file: await toFile(fs.createReadStream("/path/to/file"), undefined, {
    type: "application/json"
  })
});
```

A `Uint8Array` works exactly like the `Buffer`. For the Node read stream, the name argument is left `undefined`.